The chat helper in a museum audio-guide app won't answer. While wiring it up, the developer borrowed the one secret in the team vault, a string starting with `sk-ant-admin01-` that a colleague uses for cost reports.

That prefix marks a Console Admin API key, and an Admin API key can't call Claude, so it can't send a message. Claude Platform has two kinds of API key, each named for its main job:

| Key | Works with |
| --- | --- |
| Developer API key | APIs that call Claude, such as Messages, Files, and Managed Agents |
| Admin API key | APIs that manage and report on an organization, such as the Admin API and the Compliance API |

The chat helper sends messages, so it needs a Developer API key, which the Claude Console lists on its **API keys** page. The colleague's reporting job keeps using the admin key.